**Annotated configuration: allowlists for a strict Claude API gateway, in Python**

Some gateways reject or strip anything they don't recognize. That policy needs care with Claude models that have preserved thinking, such as Claude Haiku 5.5 and Claude Opus 5.6, where a prefix check can fail a request with a 400 error if content before a thinking block has changed. The Python below shows only the entries this feature adds. The variable names belong to the gateway, and the strings are API identifiers.

```python
extra_request_fields = {"thinking.block_binding"}
extra_request_headers = {"anthropic-beta"}
extra_betas = {"thinking-binding-controls-2026-08-01"}
extra_response_fields = {"input_transformations"}
```

**Request side.** The first three lines work together. A caller whose kept thinking would fail the check can send `"drop_block"`, but only if the gateway admits both `thinking.block_binding` and the `thinking-binding-controls-2026-08-01` beta in the `anthropic-beta` header. Leave either out and that choice is closed to the gateway's users. Admitting them is the whole job: the header and the field should go upstream as sent, with no edits.

**Response side.** The last line lets the `input_transformations` array reach the caller. One more rule concerns blocks, so a list of field names can't express it: thinking blocks whose text is empty must be returned as well. A cleanup step that treats them as blank is mistaken, because the `signature` in such a block holds the reasoning in encrypted form. Callers are expected to send back each response's whole `content` array in order, and they can't resend a block that the gateway discarded.